Cyclists describe odd noises to a bike-repair assistant built on Claude Sonnet 5.6. Most exchanges are simple, but when three fixes have failed, the developer wants the model to work harder on the next reply. Raising the top-level effort setting does that and also invalidates the cached conversation.

The Claude API accepts the effort change inside `messages` instead. The app appends a system message whose content is empty and which carries the new level:

```json
{"role": "system", "content": [], "output_config": {"effort": ...}}
```

Prompt caching matches on the prefix, and this message lands after the cached prefix, so the earlier turns are still read from cache. The top-level effort stays as it was.

This form is in beta and needs the header `mid-conversation-output-config-2026-07-01`. It also needs a supporting model: Claude Fable 5.1 or 5.2, Mythos 5.1 or 5.2, Opus 5, 5.5 or 5.6, Sonnet 5.5 or 5.6, or Haiku 5.5 (thinking on only).